**Authenticating a Claude batch request with a Google access token**

To prove identity when submitting a Message Batch to `claude.googleapis.com`, a request presents an access token from Google. Running `gcloud auth application-default print-access-token` prints the token, and shell substitution inserts it into the curl argument `-H "Authorization: Bearer $(gcloud auth application-default print-access-token)"`. The same request also sets `Content-Type: application/json` and `anthropic-version: 2026-10-21`. This bearer token in the `Authorization` header is how the example for Create a Message Batch authenticates on Google Cloud (Anthropic managed).